**Identifying a ramp limit behind a 429 on the Claude Messages API**

To find out whether a 429 `rate_limit_error` from the Claude Messages API came from growing traffic too quickly, a client can read the field shown here:

```
error.details.error_code
```

Ramp limits are the Claude API's caps on the speed at which an organization's token usage on a model increases, and they are separate from rate limits. When one of them caused the 429, Anthropic's changelog says that this field holds `ramp_limit_exceeded`.